**Q: Building a switch on `stop_reason` for my message thread loop. What do I do for a refusal versus a schema failure?**

Both end the current thread, but you edit the history differently. On a message thread (Messages API beta, header `message-threads-2026-08-12`), a continue request appends to the conversation the server holds, and a thread is append-only, so removing something takes a new create request.

- `stop_reason: "refusal"`: don't continue. Start a new thread that leaves out or rephrases the turn that led to the refusal.
- `stop_reason: "schema_enforcement_failed"`: in a loop with a schema or strict tools, the output never matched. Start a new thread without that failed response. On a stream, this can arrive as an `error` event.

In each case, send `"thread": {"type": "create"}` with the edited `messages`, plus `system` and `tools`.